The Compliance Access Key reaches everything in the Compliance API: the Activity Feed (the record of who did what and when), plus chats, files, projects, sessions, users, organization metadata, and organization settings. Pick it over a Console Admin API key whenever an integration needs content or directory data, since those endpoints require scopes that only this key type can carry. One limit applies. A standalone Claude Console organization, which has no parent organization, cannot create the key, so the content endpoints are unavailable to it.